# Concurrent Requests to the Claude API: Jobs Versus Subagents

Two situations call for sending several Claude API requests at once, and they are judged differently.

## Many independent tasks, one finish time

Suppose a catalog team must tag thousands of product listings, and what matters is when the whole job ends. Run the independent tasks concurrently and, where the task allows, pack several listings into one request. Rate limits then set the bound on the job's time. A packed request gives the model different input to read than a single-item request, so verify quality per item on an eval.

## One task with independent pieces

Suppose an agent must inspect five log archives to explain an outage. Each archive can go to a subagent, which is a separate request with its own context that returns only its finding. The task then takes as long as the slowest piece, not the sum of all five.

Before choosing subagents, settle these points:

- **Cost.** Every subagent reads its own context, so spending can rise. A cost limit covers the whole configuration, meaning the main agent and the subagents together.
- **Model and effort.** Subagents need not copy the main agent's settings. Pick a model and an effort level that fit the subtask.
- **Measurement.** Score that pick on the seconds, quality and cost of the entire task. A subagent's own numbers are not the test.

## A caveat for both

Requests sent at the same moment don't share a prompt cache. A common prefix across five simultaneous subagents, or across a burst of tagging requests, should not be counted on for shared cache savings.